**My production Zoom Scribe integration reads `ZOOM_API_KEY`, but I just found a Zoom page that talks about an SDK key. I should go ahead and rename things in my code to match, right?**

Not yet. The Scribe skill in the partner-built Zoom plugin for Claude says to verify the current credential labels in the Zoom developer UI before changing production code. It treats the differing names, which include `API key`, `SDK key` and `ZOOM_API_KEY`, as a portal/documentation naming drift issue, meaning that Zoom's own pages label credentials inconsistently. Scribe is Zoom's file/storage transcription service. Open the Zoom developer UI, see which labels it shows now, and make any code change only after that check.